**Questions and answers: Compliance API changes of late September 2026**

**Why are file names blank in the Activity Feed?**
The Activity Feed is the Compliance API's record of activities. As of September 24, 2026, it stopped returning file names, project document names, and artifact titles. On file, project document, and artifact activities, `filename` and `title` are always empty or omitted.

**Do older activities still have their names?**
No. The change covers activities recorded before that date too.

**How do I get a name back?**
Take the ID on the activity and look up the name or title with a Compliance Access Key that has the `read:compliance_user_data` scope.

**Why does a memory activity show a `system_actor` and not a person?**
Anthropic runs a bulk migration off the legacy memory experience. Since September 28, 2026, memory activities from that migration are recorded with a `system_actor`, and the actor's `service` is `memory-migration`. Earlier, such activities had a `user_actor` for the user who owns the memory.

**Were earlier migration activities corrected to match?**
They weren't relabeled. The two changes therefore differ in reach: the removal of names applies to old records, while the new actor appears only on activities recorded after its change.

**Are the local session endpoints still in beta for Microsoft 365?**
Local sessions are sessions on users' machines. For Claude for Microsoft 365 sessions in Excel, PowerPoint, Word, and Outlook, these endpoints left beta on September 24, 2026. You can recognize those sessions by a `product_surface` value that begins with `office_agents`.